**Claude Code starts but doesn't link up with Android Studio**

Priya develops mobile apps in Android Studio and starts `claude` in a separate terminal window. She assumed it would attach to her editor by itself. It didn't, so she ran `/ide`, the Claude Code command that connects an external terminal session to an IDE, and saw "No available IDEs detected".

For that message with a JetBrains IDE, she should verify that the Claude Code plugin is both installed and enabled, then restart the IDE completely.

Her first assumption also needs a check. Anyone who expects an automatic connection without running `/ide` should confirm that `claude` was launched from the IDE's integrated terminal. From an external terminal, she runs `claude` in the project's directory, then `/ide`, and selects the IDE. On WSL2, the same message usually points to NAT networking or Windows Firewall.